`created_at.gte`, `created_at.gt`, `created_at.lt`, and `created_at.lte` bound the Compliance API local session list (`GET /v1/compliance/apps/sessions/local`, Claude Enterprise only) in time. Every value is an RFC 3339 timestamp and must include a UTC offset. With a lower and an upper bound together, the upper must be later than the lower, or the request returns 400 Bad Request. Equal bounds are accepted only for the pair `created_at.gte` and `created_at.lte`.

```bash
curl --fail-with-body -sS -G \
  "https://api.anthropic.com/v1/compliance/apps/sessions/local" \
  -H "x-api-key: $ANTHROPIC_COMPLIANCE_ACCESS_KEY" \
  -H "anthropic-version: 2026-10-21" \
  --data-urlencode "created_at.gte=2026-07-01T00:00:00Z" \
  --data-urlencode "created_at.lt=2026-07-08T00:00:00Z"
```